# Decision guide: a one-way NDA under the nda-review skill

The nda-review skill in Anthropic's commercial-legal plugin sorts inbound NDAs into GREEN (route to signature), YELLOW (a lawyer looks at specific items) and RED (stop and talk to legal first). It names the categories to check but hardcodes no thresholds. The bucket for each check comes from the team's positions in `~/.claude/plugins/config/claude-for-legal/commercial-legal/CLAUDE.md`. Mutuality is one such category.

**Is the NDA unilateral?** A unilateral, or one-way, NDA has one party disclosing and the other only receiving. Claude is told to apply the team's position on mutuality.

**Does the playbook address one-way NDAs for this context?** If it doesn't, Claude is instructed to run a short questionnaire and surface the result for a human. It should neither flag RED at once nor exit, because a one-way NDA is appropriate in some situations.

**What does the questionnaire ask?**

1. Whether the user is the only party disclosing confidential information, with the other side sharing nothing back.
2. Whether this is a limited, specific disclosure, such as sharing technology with a vendor who will work on it but is not sharing its own.
3. Whether the NDA relates to M&A, employment or investment.

**What if the third answer is yes?** The triage stops and the NDA is routed to Legal, since the skill is for commercial MNDAs (mutual NDAs) only.

**Otherwise, which bucket?** Claude weighs the answers together with the playbook position to decide among GREEN, YELLOW and RED. When the playbook takes no position on the fact pattern, the instruction is to flag YELLOW and pass the questionnaire answers to the approver.